**What to ask an Owner for before deploying a Claude Enterprise MCP tunnel**

*First time doing this. The install wants tokens, and I have no idea where they come from or what I should request.*

Both kinds of token come from claude.ai, where someone with the Owner or Primary Owner role creates them. In your request, name the tunnel, because each token works for one tunnel only. Suggest a lifetime as well, since the Owner selects it: 90, 180, or 365 days for a connect token (which lets a tunnel client connect and receive requests), and 1 or 7 days for a setup token (which lets the setup component manage the tunnel's certificate authorities). A Claude Enterprise MCP tunnel can hold at most 20 connect tokens and 20 setup tokens, each counting until it is revoked.